**Q: My project uses Messages, Files, and Managed Agents on Claude Platform. Does each of those need its own kind of key?**

No, one kind covers all three. Those are APIs that call Claude, and the key that works with them is the Developer API key, a secret you create and send with each request. Developer API keys come in types, such as personal keys and service account keys.

In the Claude Console, expect a shorter name: a Developer API key appears as just an "API key," and these keys are listed on the **API keys** page. The other kind, the Admin API key, is for managing and reporting on an organization and can't call Claude.